A JWT-SVID is a workload's SPIFFE identity issued as an ordinary signed JSON Web Token (JWT), SPIFFE being the CNCF standard for workload identity. It is the only kind of SPIFFE credential that Anthropic's Workload Identity Federation (WIF) takes when a workload authenticates to the Claude API. X.509-SVIDs are not accepted, so JWT-SVIDs must be available to every SPIFFE workload that will call Claude through WIF.